**Q: For keyless Foundry sign-in in the Claude Office add-in, the Azure role I assign only lets people call Claude, correct?**

Not quite. Keyless sign-in for Claude for Microsoft 365 requires granting the users or groups who sign in the **Cognitive Services User** role on the Microsoft Foundry resource. The add-in itself uses that role only to send requests to your Claude deployments, but the role allows more in Azure. Those users can list the resource's API keys, and an API key gives full access to the resource. They can also use every other data action on the resource, such as reading agent threads and messages or reading connection credentials. Review the Cognitive Services User entry in Microsoft's list of built-in AI roles before you assign it.